**The missing `groups` claim and its two remedies**

The `groups` claim is left out of a Microsoft Entra ID token when the person belongs to many groups. A self-hosted Claude Managed Agents server then finds no match for that person in `roles`, the issuer entry's mapping from groups to roles. One remedy is configured in Entra ID: emit only the groups assigned to the application. The other is to assign app roles to people in Entra ID and add this to the issuer entry:

```yaml
groups_claim: roles
```